A data engineer named Tobias adds a new folder of database migration scripts and opens a pull request. He expected the automated review gate to ask for a second person, since these scripts touch production tables, but it let the change through without looking at anything.

The gate is the **Claude Approvals** check, which follows the policy file `.claude/approvals.yml` to decide who must approve a GitHub pull request. Its title on his pull request is **Nothing ran, not blocking: no file is covered**. That title means Approvals didn't evaluate the pull request, because the policy covers none of the changed files.

Since Tobias thinks someone should review these files, his next step is to ask whoever maintains the policy file to cover them. He finds that person by checking who last changed `.claude/approvals.yml` on the default branch.